`nda-review`, a skill in the commercial-legal plugin of Anthropic's claude-for-legal repository, sets three rules for Claude when matter workspaces are enabled. Claude loads the active matter's `matter.md` for matter-specific context and overrides. It writes outputs to the matter folder:

```
~/.claude/plugins/config/claude-for-legal/commercial-legal/matters/<matter-slug>/
```

It never reads another matter's files unless the `Cross-matter context` setting is `on`.